Dashboards built by internal teams were what researchers at Bristol Myers Squibb could stop depending on once they were able to query, work with and analyze company data themselves. Anthropic's case study ties this to a goal held across the pharmaceutical company, which was to make decades of siloed data immediately accessible and actionable regardless of its location or the function that owns it. The researchers got that direct access by using Claude.